`<system-note>` holds a note for Claude, such as how to handle the message or what changed in the session. Claude Enterprise reviewers meet it inside `text` blocks of Compliance API transcripts from Claude Tag and the new projects experience. The transcript can drop some or all of the text between tags that Anthropic added, and no field flags this. The tags remain, which can leave `<system-note></system-note>`, although an empty pair does not prove that text was left out.